Anyone looking for the published rules that govern Model Context Protocol (MCP) groups is pointed to the Working and Interest Groups page on modelcontextprotocol.io. That page carries Part 1, the governance rules, of SEP-2149, a Final Process SEP created 2025-01-15. According to the SEP's reference implementation, which reflects the design as accepted, the file behind the page is `docs/community/working-interest-groups.mdx`.